**How do I get the real input token count with caching on, and how can I tell caching is working?**

Add three fields from the usage data of the Claude API response:

```text
total_input_tokens = cache_read_input_tokens + cache_creation_input_tokens + input_tokens
```

With prompt caching, `cache_read_input_tokens` counts tokens retrieved from the cache, and `cache_creation_input_tokens` counts new tokens being written to it. The third, `input_tokens`, covers uncached tokens after the last cache breakpoint (the last `cache_control` position).

To judge how effective your strategy is, monitor the two cache fields over successive requests: one shows what you are writing, the other what you are reusing. With the Python SDK, given a `response` returned by `client.messages.create`, this prints the usage:

```python
print(response.usage.model_dump_json())
```